Hannah does QA for a language-learning app. She spent a week checking lesson prompts against `claude-opus-5-5`, and the missing date in that name worries her: could a different model be answering under it next month? She's thinking of asking the developers to hunt for a dated ID.

That isn't necessary. Dateless Claude model IDs like `claude-opus-5-5`, used from the 4.6 generation onward, are pinned snapshots. They aren't evergreen pointers that move to a newer model, so the model behind the ID doesn't change underneath the app.

Her team's app uses `ClaudeForFoundationModels`, the beta Swift package for Apple's Foundation Models framework on the OS 27 betas. Its constants mirror API model IDs, so this line selects that pinned snapshot:

```swift
ClaudeLanguageModel(name: .opus5_5, auth: auth)
```

`auth` is the app's credential. New models arrive as new constants in package releases.